**Which tool names should I expect for analysis and lookups in the full-access PocketSmith connector for Claude?**

The connector is called PocketSmith Complete Access, and it links Claude to live data in the PocketSmith personal finance software. Its Claude marketplace listing names the tools, meaning the individual operations that the connector exposes. For analysis and forecasting, they include:

- `cash_flow_forecast`
- `financial_health_snapshot`
- `find_recurring_expenses`
- `forecast_accuracy`
- `get_budget`
- `get_budget_summary`

Three further `get_` tools are listed as well: `get_account`, `get_attachment` and `get_category`. The same connector also carries `create_` and `delete_` tools that modify data, such as `create_transaction` and `delete_transaction`.